**Six responses to a tool request in the Claude Agent SDK**

The Claude Agent SDK gives an application six ways to respond when Claude requests a tool call that needs approval:

* **Approve**: the tool executes as Claude requested.
* **Approve with changes**: the input is modified before execution.
* **Approve and remember**: a suggested permission rule is echoed back, so matching calls skip the prompt next time.
* **Reject**: the tool is blocked and Claude is told why.
* **Suggest alternative**: the tool is blocked and Claude is guided toward what the user wants.
* **Redirect entirely**: streaming input delivers a completely new instruction.

Requests arrive through the `canUseTool` callback (`can_use_tool` in Python).